**Q: My Claude Code mod points its `Image` at a PNG on disk. People on the Desktop app, iTerm2 and tmux say they only see the description text. Why?**

The file path is the cause. An `Image` element whose picture comes from a path in `source.file` shows only its `alt` text in those three places: iTerm2, tmux, and the Desktop app. To get the picture drawn there, encode the data as base64 and pass it in `source.png` or `source.rgba` in place of the path.

Changing the source removes that one obstacle, but the other conditions still apply. iTerm2 draws the picture only under fullscreen rendering, and tmux has its own list of requirements, including tmux 3.3 or later and Claude Code v2.1.310 or later.